**`final_text` in the Python tool use example**

`final_text` is the variable that holds Claude's closing text block in Anthropic's single-tool Python example for the Claude API. It is taken from `followup`, the response to the request that delivered the tool result. The code searches `followup.content` for a block of type `"text"`, and the string for the user is in that block's `text` attribute.

```python
final_text = next(block for block in followup.content if block.type == "text")
print(final_text.text)
```

With `claude-opus-5-6`, the expected printout confirms the sync with Alice and Bob.